**Request body for a `static_bearer` credential**

A `static_bearer` credential holds a fixed token that is sent to an MCP server. It is created in a Managed Agents vault (Claude API, beta) by sending a body like this one to POST `/v1/vaults/{vault_id}/credentials`:

```json
{
  "auth": {
    "type": "static_bearer",
    "token": "bearer_exampletoken",
    "mcp_server_url": "https://example-server.modelcontextprotocol.io/sse"
  },
  "display_name": "Example credential",
  "metadata": { "environment": "production" }
}
```

The `auth` object names the type, the token and the server's URL. `display_name` and `metadata` are optional additions that label the credential.